**How precise `estimated_tokens` is**

`estimated_tokens`, the thinking-token estimate on `thinking_delta` stream events of the beta Claude Messages API (present when the `thinking-token-count-2026-05-13` beta is set), is a deliberately lossy display hint. Each count is a non-negative multiple of a fixed quantum, and the cadence at which counts arrive is rate-limited. It is therefore not a billable count, and `usage.output_tokens` remains the authoritative figure.